**Q: Lookup IDs won't work for us. Our library's policy assistant on Claude needs to answer in ordinary sentences. How can its output still be limited for a non-promptable offering?**

Use sources you control. For a non-promptable product that replies in sentences, the output guardrail on Claude Platform has two parts. First, have Claude answer only from your own content, which here means the library's policy documents. Second, check each reply against that content with the citations feature before you display it, so the check happens ahead of the patron reading anything. Keep in mind that citations can't be combined with structured outputs in one request, so requests that use this approach go without a structured outputs schema.